Ngozi is setting up an agent that should only look through a translation agency's files. Her first draft switches off each built-in tool individually, and she worries about missing one.

In Claude Managed Agents (beta, header `managed-agents-2026-04-01`), the built-in toolset `agent_toolset_20260401` has a `default_config` that applies to all tools in the set. It has two fields. `enabled` says whether tools are available to Claude by default, and it is true if not specified. `permission_policy` is the default policy that controls whether tool calls are auto-approved or require confirmation. A tool's `enabled` value in `configs` overrides the default, so Ngozi turns everything off and restores two tools:

```json
{
  "type": "agent_toolset_20260401",
  "default_config": {
    "enabled": false,
    "permission_policy": {"type": "always_ask"}
  },
  "configs": [
    {"name": "read", "enabled": true},
    {"name": "grep", "enabled": true}
  ]
}
```

This object belongs in the `tools` array of `POST /v1/agents`. `always_ask` requires user confirmation before execution; the other policies are `always_allow` and `auto`.